**Can I regex Claude's thinking titles to drive a step tracker? I noticed a couple start with "Outlining the", so I thought I'd match on that and count steps.**

Don't parse them. Thinking titles, the short status lines that the Claude Messages API streams in beta when `thinking.display` is `"titles"`, have no stable format. Their wording can change, the number of titles can change, and even the language they are written in can change. A pattern built on "Outlining the" could stop matching, and a step counter would be unreliable because a thinking block can have several titles or none.

Treat each title as display text: show the latest one to the user, and keep your application logic independent of what it says.